A marketing analyst named Tomás asked for more Claude usage two weeks ago and was turned down. A campaign deadline has now moved up, his manager agrees he needs more, and the button he clicked in claude.ai is gone.

The missing button follows from the earlier refusal. When an admin declines a spend limit increase request in a Claude Enterprise organization, its status becomes `denied`, and claude.ai hides that member's request button for 30 days counted from the request's `resolved_at` timestamp. Tomás does not have to wait out that window, because an admin can raise his limit directly at any time. With the Claude Enterprise Admin API (public beta, for Enterprise plans with usage credits enabled), the admin sets a per-user override through `POST /v1/organizations/spend_limits`, using a key that has the `write:spend_limits` scope.